Kenji schedules volunteers for a food bank and has little patience for software setup. His calendar is already linked to his Claude account, and he asks what he has to download or configure before Claude can check it from the staff Slack channel.

There is nothing to install. Personal connectors in Claude Tag (beta), Anthropic's product for adding Claude to a Slack channel, let Claude use the tools a person has connected to their Claude account. Kenji asks @Claude in the channel for something only he can reach, such as a time that works on his calendar. When a request of his needs one of his connectors, Claude asks him the first time and then uses it in the thread. Anthropic announced this on September 24, 2026, when it was rolling out on Team plans, with Enterprise to follow.